**A string comparison that never matches**

A recycling-rules assistant for a city council should log why a request was refused, but its check `unsupported == "cache_control"` is always false.

The assistant uses message threads on the Claude API (beta header `message-threads-2026-08-12`). Most requests that threads can't handle, though not all, get a 400 with the code `thread_unsupported_request`. The cause is in `error.details.unsupported`, which is an array and may be absent:

```json
"details": {
  "error_code": "thread_unsupported_request",
  "unsupported": ["cache_control"]
}
```

Test for membership in the array, after confirming that the field exists. Don't read it as a complete list of problems, because a request that breaks several conditions gets an error naming only one. To recover, drop the named feature from the request, or send the full conversation without the `thread` parameter.